`tool_result` blocks carry a tool's output back to Claude, and sending them is the last of four steps in a hand-written tool loop with the Claude API's Go SDK. First, each tool is declared as a `ToolParam`. Second, the code checks the response's `StopReason`. Third, it executes the tools Claude requested. The declaration step looks like this:

```go
addTool := anthropic.ToolParam{
    Name:        "add",
    Description: anthropic.String("Add two integers"),
    InputSchema: anthropic.ToolInputSchemaParam{
        Properties: map[string]any{
            "a": map[string]any{"type": "integer"},
            "b": map[string]any{"type": "integer"},
        },
    },
}
tools := []anthropic.ToolUnionParam{{OfTool: &addTool}}
```